Anthropic has told a document-search vendor that its customers apply directly to Anthropic. The vendor's engineer had already started building a job to match customers against an eligibility list, and assumes the legal side is finished because the company accepted the zero data retention (ZDR) terms earlier.

Both assumptions need correcting for Enterprise Frontier Safeguards (EFS) on Claude Platform. When customers apply to Anthropic, a separate onboarding flow replaces three standard steps: checking eligibility, creating and marking the user profile as eligible, and waiting for approval of that mark. The vendor needs neither the eligibility list nor the matching script, so the job can be dropped.

The terms remain to be handled. While setting up its organization, the vendor accepts the EFS terms, even though it already accepted the ZDR terms.